**Our cleanup script flags every Claude model string with a 4 in the version as obsolete. Is that rule safe?**

It would flag five models that are still current and Active on the Claude API. Four of them match the newer Opus and Sonnet models on limits, with 1M tokens of context and 128K tokens of max output: Claude Opus 4.8 (`claude-opus-4-8`), Claude Opus 4.7 (`claude-opus-4-7`), Claude Opus 4.6 (`claude-opus-4-6`) and Claude Sonnet 4.6 (`claude-sonnet-4-6`).

The fifth is Claude Haiku 4.5 (`claude-haiku-4-5`), which has smaller limits of 200K context and 64K output. Exempt these five aliases from the rule, along with `claude-haiku-4-5-20251001`, the dated full ID of Claude Haiku 4.5, in case a config uses that form.